Why does a role that only uploads hold a decrypt permission? A developer at a drone-photography agency flags it while reviewing the Amazon S3 setup for Enterprise Frontier Safeguards (EFS) on Claude Platform, wondering whether the writer can also download files. The setup gives Anthropic separate role policies for writing and for reading retained data:

| Policy | S3 actions | Folders | KMS actions |
|---|---|---|---|
| `anthropic-ingest` | `s3:PutObject`, `s3:AbortMultipartUpload`, `s3:ListMultipartUploadParts` | `slab/`, `media/` | `kms:GenerateDataKey`, `kms:Decrypt` |
| `anthropic-read` | `s3:GetObject`, `s3:GetObjectVersion`, prefix-limited `s3:ListBucket` and `s3:ListBucketVersions` | `slab/`, `media/`, `slab-manifest/` | `kms:Decrypt` |

`anthropic-ingest` has no `s3:GetObject`, and `anthropic-read` has no `s3:PutObject`. Each S3 grant also covers the same folders under `safeguards-data/`. The KMS grants apply only to the bucket's own key, and a `kms:ViaService` condition makes them work only for calls that pass through S3.